Suppose a company offers Claude to many customers and one of them holds its own Enterprise Frontier Safeguards (EFS) bucket in Amazon S3. The bucket's IAM roles should respond only to calls Anthropic makes on that one customer's behalf, not to calls for the entire organization, which may include other customers of the company. That narrowing comes from passing the customer's `uprof_` identifier, which the company has, as the CloudFormation parameter `UserProfileId`. Because the parameter is blank by default, omitting it gives the organization-wide scope.